# Two engineers reuse an agent's code on Claude Sonnet 5.5

Dana wrote an agent by following Anthropic's structured outputs and strict tool use guidance for models later than Claude 5.5. Raj must run a copy on Claude Sonnet 5.5. Strict tools are tools marked `strict: true`.

**Raj:** Can I keep your streaming handler?

**Dana:** Check it first. I built it from the guidance on streaming structured outputs and streaming strict tool calls, plus the notes on strict tool inputs for streaming messages and fine-grained tool streaming. None of that describes Claude Sonnet 5.5. Structured outputs also stream in smaller pieces there than on later models.

**Raj:** Your comments on cut-off JSON mention leaving room for twice the output.

**Dana:** That note covers later models only. So do the notes on output that the response doesn't return and on stopping before the limit.

**Raj:** And the order of properties?

**Dana:** The order in the general schema rules isn't yours either. Claude Sonnet 5.5 writes properties in the order the schema lists them, required or optional. The structured outputs note on citations with web search is also limited to later models.

**Raj:** Does anything about tool calls carry over?

**Dana:** Two things do. Keep running tools only when the stop reason is `tool_use`, and follow the strict tool use warning about when to run tool calls, which applies to all models. The remaining guidance on strict calls that are missing, cut off, or don't match describes later models.